Scientific skepticism or IT friction that stalls initiatives is a sign of the lowest readiness for change, and silos between R&D, regulatory and manufacturing show the same for collaboration. Organizations in the middle see scientists using AI tools inconsistently, and they hold regular cross-functional meetings as shared goals emerge. The most ready have proven change management, high trust among researchers and compliance teams, and integrated teams spanning discovery, clinical, CMC (chemistry, manufacturing and controls) and regulatory affairs. Anthropic's Life Sciences AI Adoption Index uses these descriptions for its change management and cross-functional collaboration scores.